Five hundred is the most skills that one Claude Managed Agents session can have, with prebuilt and custom skills sharing the total. A session using all four prebuilt skills therefore has room for 496 custom ones. Which prebuilt skill to add follows from the deliverable: `pptx` for a presentation, `xlsx` for a spreadsheet, `docx` for a document and `pdf` for a PDF. A custom skill is added by referring to its `skill_id`.